Describing a chart in words is a task that takes an image in and sends text out. Drawing a new chart as an image is the reverse, and it falls outside what Claude Sonnet 5 produces. This model accepts text and images within a context window of 1M tokens and replies in text only. January 2026 serves as both its training data cutoff and its reliable knowledge cutoff.